**I want an alert that fires only when Messages API calls fail because our tier's monthly spend cap is used up. Which field do I match?**

Match `error.details.error_code` against `enforced_spend_limit_reached`. The status (429) and the type (`rate_limit_error`) are shared with ordinary rate limit errors, so on the Claude Messages API the error code is what separates the two:

```json
{
  "type": "error",
  "error": {
    "type": "rate_limit_error",
    "message": "You have reached your API usage limits: your organization has crossed its monthly API usage threshold, set based on your organization's API tier. You will regain access on 2026-09-01 at 00:00 UTC.",
    "details": { "error_code": "enforced_spend_limit_reached" }
  },
  "request_id": "req_018EeWyXxfu5pfWkrYcMdjWG"
}
```

Include `message` in the alert text, since it states the date and time (00:00 UTC) when access returns.